Teams running on a version 4 Claude Opus model have three choices that remain Active and recommended, each with 1M tokens of context and a 128K-token output ceiling. Those are the same limits that Claude Opus 5, 5.5 and 5.6 have. In the Claude API, the model IDs to use are `claude-opus-4-6` for Claude Opus 4.6, `claude-opus-4-7` for Claude Opus 4.7 and `claude-opus-4-8` for Claude Opus 4.8.